**I already use prompt caching from Python. What argument do I add for cache diagnostics, and what should the follow-up call keep the same?**

Add `diagnostics` to `client.beta.messages.create(...)` or `client.beta.messages.stream(...)` in the Anthropic Python SDK, and leave `cache_control={"type": "ephemeral"}` in place for prompt caching. Below, `r1` is a first response sent with `diagnostics={"previous_message_id": None}`, and `SYSTEM` is its system prompt. The follow-up reuses the same `model` and `system`, resends the earlier user message, adds Claude's reply through `r1.content`, then appends the new question.

```python
r2 = client.beta.messages.create(
    model="claude-opus-5-6",
    max_tokens=1024,
    cache_control={"type": "ephemeral"},
    system=SYSTEM,
    messages=[
        {"role": "user", "content": "Summarize section 1."},
        {"role": "assistant", "content": r1.content},
        {"role": "user", "content": "Now summarize section 2."},
    ],
    diagnostics={"previous_message_id": r1.id},
)
```

Passing `r1.id` tells the Claude API which request to compare against.